**On-call runbook: starting, restarting and recognizing the CLI worker**

Scope: our Claude Managed Agents environment of type `self_hosted`, whose work queue is polled by the `ant` CLI.

*Cold start.* Export the environment key, then launch the poller:

```sh
export ANTHROPIC_ENVIRONMENT_KEY=sk-ant-oat01-...
ant beta:worker poll --environment-id env_... --workdir /workspace
```

The process that comes up offers only the fixed built-in toolset, and it mounts no memory stores.

*Which credentials is it using?* Look at the command line first. If `--environment-key` is present, that value beats `ANTHROPIC_ENVIRONMENT_KEY`. Where a flag is absent, the command reads `ANTHROPIC_ENVIRONMENT_ID` or `ANTHROPIC_ENVIRONMENT_KEY` from its environment.

*Which directory is it using?* `--workdir` sets where tools operate and where tool calls are sandboxed. A poller launched without the flag works in `.`, so check the directory that it was started from.

*Other flags.* An unset `--max-idle` means `60s`. `--log-format` is accepted as well, and `ant beta:worker poll --help` describes both.

*Restart.* Send SIGTERM or SIGINT and wait. The poller finishes draining its in-flight work before it exits cleanly, so a delay after the signal is expected while a work item is active.

*Two process names.* On hosts that use one container per session you will see both commands. `ant beta:worker poll --on-work <script>` lives on the host and invokes the script for each work item. `ant beta:worker run --workdir <dir>` is the entrypoint inside the container that the script starts. A container whose session needs memory stores has the SDK worker as its entrypoint in place of `ant beta:worker run`.